# Troubleshooting: Idira SWA federation to the Claude API does not work

This checklist applies to workloads that exchange an Idira Secure Workload Access (SWA) JWT-SVID, a short-lived token carrying a SPIFFE ID, for an Anthropic access token, with spiffe-helper writing the JWT-SVID to a file.

**Does the token live too long?** Look at `jwt.token_ttl` on the trust domain. By default Anthropic rejects a JWT-SVID that lasts more than `3600` seconds, so the setting has to be `3600` or less.

**Can Anthropic get your public keys?** Fetch the trust domain's `oidc_discovery_url` with no credentials from outside your own network. Compare the returned `issuer` with your issuer URL and accept only an exact match. Follow `jwks_uri` as well, and verify that `keys` is not empty.

**Does the rule name the right identity?** The process that SWA identifies is spiffe-helper. Build the SPIFFE ID in your federation rule from wherever the helper runs, which in Kubernetes is the pod's namespace and Kubernetes service account.

**Did the problem start after the SWA Agent restarted on Kubernetes?** Check what the sidecar mounts. Its `hostPath` volume should mount the directory `/tmp/swa-agent/public` at that same path. The directory mount, as opposed to mounting the socket file, is what keeps working across agent restarts.

**Did the problem start after a VM or bare-metal reboot?** The tmpfs `cert_dir` that keeps the token off disk is cleared by a reboot. The system service running `spiffe-helper -config helper.conf` as the workload's user must recreate it at start. In systemd, that means `RuntimeDirectory=swa-agent/anthropic` together with `RuntimeDirectoryMode=0700`.